**Optional functionality in the Anthropic Rust SDK**

The Anthropic Rust SDK is the `anthropic` crate, an async library for calling the Claude API from Rust. It is in beta. Some of its functionality sits behind Cargo features, which are named switches that a project turns on for a dependency. Cargo can enable one at the moment you add the crate:

```bash
cargo add anthropic --features <feature>
```

Replace `<feature>` with the name of the capability that your program needs. Three examples show how different these capabilities are.

The first, `admin`, extends what the SDK can reach: it adds the Admin API. A Rust tool that has to call that API is built with this feature enabled.

The second, `schemars`, concerns structured outputs. With it on, the SDK gains JSON schemas derived from your own Rust types, so the schema that you use for a structured output comes from a type in your code.

The third, `native-tls`, changes the transport layer. The SDK otherwise relies on rustls for TLS, and this feature puts the operating system's TLS library in its place.

```bash
cargo add anthropic --features admin
cargo add anthropic --features schemars
cargo add anthropic --features native-tls
```

Other features cover cloud platform clients (`bedrock`, `aws`, `vertex`, `google-cloud`, `foundry`), OpenTelemetry spans (`opentelemetry-0_33`) and a mock client (`test-util`). Even those names do not exhaust the set. The crate's reference at https://docs.rs/anthropic lists the remaining features.